Priya runs two Claude Code sessions on one repository, one for a search feature and one for a crash fix, and she wants a guarantee stronger than asking Claude politely to stay in its own folder.

Worktree isolation covers this need. A git worktree is a separate working directory with its own branch. A Claude Code session becomes isolated in one in two ways: she starts it with `--worktree` and without `--tmux`, or Claude moves the session there with the `EnterWorktree` tool.

```bash
claude --worktree feature-auth
```

While the session is isolated, Claude Code blocks tool calls caught by three checks: file edits aimed at the main checkout, commands whose working directory is the main checkout, and commands that redirect git into it. Launching with `--worktree --tmux` does not make the session isolated. The checks are not exhaustive, since a command such as `cp` can still write to the main checkout.